**MCP tunnel release 3.0.0**

Release 3.0.0 of the MCP tunnel stack for Claude Enterprise came out on December 15, 2026. It marks two firsts: it is the first published release of Helm chart 3, and it is the first published release of the reference Docker Compose file. The release takes its name from the version of its Helm chart, `tunnel` `3.0.0`.